To record what is being tested, for which condition and in whom, the clinical-trial-protocol skill (in Anthropic's anthropics/healthcare repository on GitHub) assigns each answer its own JSON field. Whether the product is a "device" or a "drug" goes in `intervention_type`. Its name and description go in `intervention_name` and `intervention_description`, the indication or intended use in `indication`, the patient group in `target_population`, and any considerations the user raised in `special_considerations`. A generated identifier fills `intervention_id`. All seven belong to the file `waypoints/intervention_metadata.json`.